A person on Claude's Free, Team, or Enterprise plan has no access to the browser that Anthropic hosts on its servers for Claude. Someone on Pro, Max, or Ultra is on an eligible plan, but may not have it yet, because it is a beta feature that is reaching those plans gradually across web, desktop, and mobile. The feature with these availability limits is the cloud browser.